An offboarding script at a podcast-transcription company clears a customer's eligibility setting every time a plan changes. A radio network is about to move from one data-handling arrangement to another, and a developer wonders whether the script should run as usual and set a second flag afterward.

There is no second flag. On Claude Platform, a single eligibility mark on the customer's user profile covers both Enterprise Frontier Safeguards (EFS) and zero data retention (ZDR). Since the radio network is leaving EFS for ZDR, the company keeps the mark and only moves the traffic off EFS. Those requests go through the workspace for ZDR traffic, unless the rules for stopping ZDR apply, and they keep carrying the user profile ID.

The script's removal step belongs only to customers who won't be served with ZDR.